Vuetify MCP is a hosted server, and its endpoint is:

```
https://mcp.vuetifyjs.com/mcp
```

The endpoint is served over streamable HTTP. Vuetify MCP is the official Model Context Protocol (MCP) server for the Vuetify ecosystem, and its Claude marketplace listing says that it gives Claude, Cursor, Grok and other MCP clients live access to Vuetify APIs and guides.